One letter case holds up a bike-route planner. Its PHP backend lets Claude call a tool with a list of waypoints, and the developer wants to display those arguments while they are being written. Typing from habit, she reads a property called `partialJson`, and the preview does not work.

In the Anthropic PHP SDK the name is `partialJSON`, with all four letters of `JSON` in capitals. The property belongs to `InputJSONDelta`, the delta type that carries a streamed fragment of tool input:

```php
if ($event instanceof RawContentBlockDeltaEvent && $event->delta instanceof InputJSONDelta) {
    echo $event->delta->partialJSON;
}
```

These fragments are for showing input as it arrives. The parsed input comes from the final message that `MessageAccumulator` builds; it is empty when the JSON was invalid and needs validating before the tool runs. On `->beta->messages`, the classes are the `Beta`-prefixed ones in `Anthropic\Beta\Messages`.